# Worked example: restoring a Claude Desktop policy in one WSL distribution

An administrator's Claude Desktop policy includes sandbox limits. One developer runs Code sessions in WSL (Windows Subsystem for Linux), and the distribution there uses its own Claude Code managed settings, which replace the policy and lack one of those limits.

**1. Make sure the check is available.** The administrator confirms the developer's Claude Desktop version. At 18.19841.0 or later, Claude Desktop asks Claude Code in a WSL Code session whether it applies the organization's policy values. The developer's installation meets that minimum.

**2. Read the signal.** The collector has a `desktop_ssh_policy_check_failed` event. The name suggests an SSH session, but `backend_kind` is `wsl`, which identifies the origin as WSL. Such an event means two things were true: Claude Code answered that it doesn't apply the values, and a limit from the policy was missing.

**3. Change the right settings.** The key to set is `parentSettingsBehavior`, its value is `"merge"`, and it belongs in the Claude Code managed settings that this distribution uses. In the example those settings are in a `managed-settings.json` file, so the administrator adds:

```json
{
  "parentSettingsBehavior": "merge"
}
```

Had a `policyHelper` supplied the settings, this key would not have helped, because Claude Code never merges Claude Desktop's values with a helper's output.

**4. Verify.** The administrator asks the developer to start a new session in that distribution. A new session is the check for a WSL fix, and in this case it opens with no policy message.